`output_config.effort` is the Messages API setting that governs how many tokens Claude spends on a response. On Claude Sonnet 5.6 it is the main control over both the amount of thinking and the cost of a request, because adaptive thinking on this model is always on. The level does not have to stay fixed for a whole conversation. Per-message effort, available on supported platforms, switches Claude Sonnet 5.6 to another level partway through while keeping the prompt cache.